A sales operations analyst works on a team with its own definitions for its metrics. Four times a year she needs a slide deck for the business review, and she is tired of pasting in the same definitions before each one.

Anthropic used nearly this case to illustrate the memory shared by Claude chat and Claude Cowork, announced on August 25, 2026. Cowork is where a user hands Claude a task, such as building a deck. In Anthropic's example, the user explains once in chat how the team defines its metrics, and every quarterly business review deck that Cowork builds after that uses them, with no rebriefing. This works because Cowork's memory is the same one used in chat. A second example from Anthropic has a user brainstorm a conference agenda in chat, after which Cowork knows the headcount, the city, and the speakers.